Can an application that has moved to Claude Opus 5.6 fall back to a fixed thinking budget if adaptive thinking gives different results? It cannot. A fixed budget belongs to extended thinking, which a Claude API request selects by setting `thinking.type` to `"enabled"`, and every Claude 4.7 or later model answers that setting with a 400 error. Rollback plans that restore `budget_tokens` therefore don't apply to those models. The following Python SDK argument is the one that fails there:

```python
# 400 error on Claude 4.7 and later models
thinking={"type": "enabled", "budget_tokens": 10000}
```